**A plugin with both a CLI and a hook**

A version that declares a CLI and a hook is classed as `remote`, because an MCP server, a CLI, or anything counting as one outranks all other declarations. Remove the CLI and the hook makes it `privileged`, the value also given when the server cannot exclude such a condition. Remove the hook as well, leaving skills, commands, and agents with no file that meets a privileged condition, and it is typically `contained`. The Claude Enterprise Plugins API reports this classification in the `reach` field.